Will Larson's webinar "How to Roadmap with Decisions Rather Than Dates" starts from a claim about engineering leadership. According to its description, many of the field's "best practices" have been built around managing dates, timelines and priorities. The description argues that, as AI harnesses have improved over the past two years, it is increasingly possible to lead differently, with a roadmap constrained by decisions rather than dates. The session discusses how to move toward operating in a decision-constrained engineering organization.